**`install-plugin` links and marketplaces that aren't configured yet**

The Claude Code VS Code extension's `install-plugin` URL (`vscode://anthropic.claude-code/install-plugin`) normally opens the plugins dialog on the linked plugin's scope choice. One step comes earlier when the plugin's marketplace, which lists the plugin, isn't configured in the recipient's Claude Code yet: the dialog first asks them to add that marketplace. The plugin itself still isn't installed until they pick a scope.